A pipeline engineer is about to batch-convert a month of instrument exports and wants a quick test beforehand that a parser exists for a given vendor.

The reference for the instrument-data-to-allotrope skill, in Anthropic's Bio-Research plugin, shows a check with the allotropy Python library. It imports `get_parser` from `allotropy.parser_factory` and calls it with a value of `Vendor`, the enum from the same module that names supported instruments. The call sits inside a try/except block. If `get_parser` returns, the code prints "Supported!"; if it raises an exception, the code treats the vendor as not supported and prints the error. Here the check uses `BECKMAN_VI_CELL_BLU`, the value for Beckman Coulter Vi-CELL BLU.

```python
from allotropy.parser_factory import Vendor
from allotropy.parser_factory import get_parser

try:
    parser = get_parser(Vendor.BECKMAN_VI_CELL_BLU)
    print("Supported!")
except Exception as e:
    print(f"Not supported: {e}")
```